`copyBlock(btn)` is the click handler for the copy block in Anthropic's Small Business plugin, a component holding text for the owner to paste elsewhere. It reads the text of the `<pre>` after the button, passes it to `navigator.clipboard.writeText`, and shows "Copied" for 1500 ms. When the API is missing or the call fails, it runs `fallbackSelect(btn)`, which selects the text instead and relabels the button "Selected — press Cmd/Ctrl+C".

```js
function copyBlock(btn) {
  const text = btn.nextElementSibling.textContent;
  const done = () => { btn.textContent = 'Copied'; setTimeout(() => btn.textContent = 'Copy', 1500); };
  if (navigator.clipboard?.writeText) {
    navigator.clipboard.writeText(text).then(done).catch(() => fallbackSelect(btn));
  } else {
    fallbackSelect(btn);
  }
}
```